**Q: We're staying on `bedrock-runtime` for Claude for now. Right client, and any catches?**

Use `AnthropicBedrock`. The `bedrock-runtime` route is the legacy Amazon Bedrock integration for Claude, and `AnthropicBedrock` is its SDK client. `AnthropicBedrockMantle` is a different client, the one for Claude in Amazon Bedrock, so don't swap it in here. The legacy integration offers both global and regional endpoints. The catch is that some features are not supported on it, so compare what your application needs with the list of unsupported features before building further. That list, the model IDs, the endpoints and the client for each language are at `https://platform.claude.com/docs/en/build-with-claude/claude-on-amazon-bedrock-legacy.md`.